Some video briefs already settle whether anyone speaks. A user who hands over a script, or who writes "voiceover", "explainer", "creator says", "talking-avatar" or "ad with script", has signalled speech clearly enough that no spoken-or-silent question is needed. The next steps are to build the script, include it in the plan summary that precedes generation, and run the job with the quoted lines inline and this setting:

```
generate_audio: true
```

Claude follows this path under the QuickDesign CLI skill (`quickdesign`) from the anthropics/claude-plugins-community repository.